About 4,500 times a day, a change was deployed to production at one company, giving many opportunities for something to go wrong. At that rate, good practices are needed to ensure that whatever ships meets the intended quality. The figure describes Spotify and was given by Niklas Gustavsson, who cited it in agreement when Boris Cherny, the creator of Claude Code, suggested on Office Hours that going faster calls for even more investment in reliability.